**Bundled `code-review` and `verify` skills in Claude Code**

`code-review` and `verify` are skills bundled with Claude Code. A custom command file in `.claude/commands/` that takes one of those names shadows the bundled skill. For example, creating `.claude/commands/code-review.md` means the file's command is the one in effect for that name. In a Claude Agent SDK session, the `slash_commands` array in the init message lists the name once, not once for the file and again for the bundled skill.